About an hour of describing the task to Claude Code was enough for an ABC Legal account manager with no automation experience to replace a weekly manual chore. A customer needed ongoing records from EvidenceChain.com, the company's proprietary site where courts, plaintiffs and defendants check field service records such as the process server, the attempt time and delivery photos. Now a database report identifies matching jobs, a browser built into the Claude Managed Agent fetches each PDF, and the files go to the customer's FTP server every day. ABC Legal calls it the EvidenceChain™ Delivery Agent.